A contractor named Tomasz is writing a C++ bot that records a client's weekly Zoom calls from a server. He wants the bot to find out whether it is allowed to capture media before trying, and to know what is missing when it is not allowed.

The Zoom plugin's `meeting-sdk/linux` skill gives a three-step pattern for the Zoom Meeting SDK for Linux. Get the recording controller from the meeting service, ask it whether raw recording can start, and start only when the answer is `SDKERR_SUCCESS`:

```cpp
auto* record_ctrl = meeting_service->GetMeetingRecordingController();

SDKError can_record = record_ctrl->CanStartRawRecording();
if (can_record == SDKERR_SUCCESS) {
    record_ctrl->StartRawRecording();
    // NOW you can subscribe to audio/video
} else {
    // Need: host/co-host status OR recording token
}
```

The check matters because this SDK demands explicit permission for raw data. When `CanStartRawRecording()` fails, Tomasz's bot needs host or co-host status, or a recording token.